**Briefing: the Math Olympiad plugin**

Math Olympiad is a plugin in the Claude marketplace on claude.com. Its purpose is solving competition mathematics, and its listing names three contests as examples: the IMO, the Putnam and the USAMO.

*How it checks its work.* The listing describes the plugin's checking method as adversarial verification. An adversarial check is one in which the checker sets out to break an argument. The listing contrasts this with self-verification, where the solver reviews its own solution, and claims that the adversarial approach "catches what self-verification misses."

The checking is done by what the listing calls fresh-context verifiers. Fresh context means that a verifier begins from a new context, separate from the one in which the proof was worked out. In the listing's words, these verifiers "attack proofs with specific failure patterns," so their review is a search for particular ways in which a proof can go wrong.

*How it handles doubt.* The description closes with a short statement of policy: "Calibrated abstention over bluffing." Abstention is declining to give an answer, and calibrated means that the choice to decline tracks how well supported the answer actually is. Bluffing is the behavior that the plugin says it avoids, namely presenting a shaky solution as if it were sound.

*Whose claims these are.* The statements about catching missed errors and about preferring abstention both come from the plugin's own marketplace listing. They describe what Math Olympiad says about its approach to problems from the IMO, Putnam and USAMO.